**My Claude ticket classifier's eval script already prints accuracy and token usage. Is that enough to call the evaluation done?**

Not yet. The script gives you the values for measuring accuracy and cost per classification, but those numbers only mean something against a standard. A proper evaluation of a Claude API ticket-routing classifier also needs clearly established thresholds and benchmarks that define what counts as a good result.

With thresholds fixed, you can judge at scale, and on impartial evidence, which routing method serves you best. They also show what you might have to change so that the classifier fits your requirements. Write down a target for each metric, then compare the script's output with those targets.